**Do all the tools in the FactSet listing for Claude share one naming pattern? It looked to me like they all start the same way.**

They do. The FactSet AI-Ready Data listing in the Claude marketplace, which connects FactSet's financial data and analytics to Claude, names 24 tools, and each name begins with the prefix "FactSet_". FactSet_GlobalPrices and FactSet_Fundamentals are two examples. What follows the underscore varies: some names use a single word, as in FactSet_People and FactSet_Ownership, some join several words, as in FactSet_DebtCapitalStructure, and some use capital letters alone, as in FactSet_RBICS and FactSet_QFL. None of the 24 departs from the prefix.